`claude_artifact_id` and `type_claude_artifact_id` name two different artifacts on the `claude_artifact_type_default_updated` activity, which Anthropic's Compliance API (`GET /v1/compliance/activities`) records when an organization's default for a Claude artifact type is set or cleared. `claude_artifact_id` is the tagged ID of the artifact that was made the default, or of the one that was the default until it was cleared. `type_claude_artifact_id` is the tagged ID of the published artifact that defines the template, for example the design-system template, whose default changed.